**Got "The import can't start until a one-time download finishes". Did that error kill the download? What now?**

No, the message doesn't stop it. In Claude Desktop on third-party (3P), the download in question is the Claude CLI binary, the helper program that carries out claude.ai imports. If that download is in progress when the import wizard shows the message, it keeps going. If the download failed, starting the import again makes the app retry it. The same action covers both cases: give it a few minutes, then run the import once more. Should the message come back after that, ask your administrator for help.